**Q: My Claude Code `PreToolUse` hook returns `"continue": false`, yet the tool call ran anyway. Isn't that field supposed to block it?**

It isn't. In Claude Code hook JSON output, `continue` controls Claude's turn, not the tool call. The field defaults to `true`, and setting it to `false` makes Claude end its turn after the hook runs. It doesn't block a `PreToolUse` tool call. To block the call as well, your hook must also return `permissionDecision: "deny"`.

Scope matters too. When the hook runs inside a subagent, `continue: false` stops only that subagent. And for a `PreToolUse` hook, the stop doesn't apply when the permission check refuses the call.